On his way home from the bus stop, a primary school teacher realizes he has no plan for the evening meal. He would like to ask for ideas out loud and keep walking.

Claude for Apple Watch covers this case, and Anthropic's announcement uses the same example: "asking what to make for dinner while you walk." The announcement names two things a user can do from the wrist. One is starting a new voice conversation with Claude, and the other is approving actions. The dinner question calls for the first. With Claude updated on his iPhone and the phone nearby, the teacher opens Claude on his Apple Watch, starts a new voice conversation and asks what he should cook.